**`Validation passed with warnings` from `claude plugin validate`**

`Validation passed with warnings` is the result that `claude plugin validate` gives when a Claude Code plugin manifest loads but contains something to fix. Examples include an unknown top-level field that Claude Code strips, a `name` that isn't kebab-case (lowercase words joined by hyphens, like `deploy-tools`), and a missing `version`, `description` or `author`. Adding the `--strict` flag turns these warnings into failures, which suits CI.